**How tool search adds the schemas it finds**

Tool search, the server-side Claude API tool for discovering tools in a large library, handles each discovered schema by appending it to the request. It does not swap new schemas in for existing ones. The distinction matters for prompt caching: appending leaves the earlier content of the request as it was, so the prompt cache is preserved while Claude gains access to the tools that it has found.